**Where each tool definition property comes from in Ruby**

A tool defined as an `Anthropic::BaseTool` subclass in the Anthropic Ruby SDK gets its `name` from the class name, its `description` from `doc`, and its `input_schema` from the declaration of the same name. That leaves properties like `input_examples`, `eager_input_streaming`, `allowed_callers`, `defer_loading`, `cache_control` and `strict`. All of those, along with any other remaining property, go through one declaration called `tool_options`.

```ruby
class Calculator < Anthropic::BaseTool
  doc "i am a calculator and i am good at math" # description
  input_schema CalculatorInput                  # input_schema
  tool_options strict: true                     # everything else
  # ...
end
```